The `read:analytics` scope must be on the Analytics API key used for reports by project tag, the beta breakdown of Claude Enterprise usage and cost by labels on claude.ai projects in the Usage and Cost Analytics API. The organization's primary owner turns on the Analytics API and then creates this key. One kind of key is excluded: a key that belongs to a parent organization can't report by project tag.